# Design Note: Moving the Expense Agent to the Claude Agent SDK

**Scope.** The expense-approval service is a single Python agent on the OpenAI Agents SDK with one custom tool, `check_policy`. This note records how its parts map to the Claude Agent SDK and how the result is observed.

**Primitive mapping.**

| OpenAI Agents SDK | Claude Agent SDK |
|---|---|
| `@function_tool` | `@tool` |
| `Agent` | `ClaudeAgentOptions` |
| `@input_guardrail`, `@output_guardrail` | plain pre- and post-checks |
| `Runner.run` | `ClaudeSDKClient` |

**Tools.** Custom tools carry explicit schemas instead of schemas derived by type-hint introspection. The definition that a developer writes is the one the model receives. Tools are grouped in an in-process MCP (Model Context Protocol) server, named `policy_server` in this service, which reaches the agent through the options given to `ClaudeSDKClient`.

**Tool names.** The reference to a tool combines the server's registration key with the tool name. Registering `mcp_servers={"expense": policy_server}` makes `check_policy` addressable as `mcp__expense__check_policy`. That string goes in `allowed_tools` on `ClaudeAgentOptions`. If subagents are added later, the `tools` list of each `AgentDefinition` uses the same string.

**Observability.** Cost and token usage per turn come with every `ResultMessage`, through `.total_cost_usd` and `.usage`, and require no additional setup. In place of a built-in tracing dashboard, the SDK is OpenTelemetry-native and sends data to the team's existing stack. It shares the Claude Code runtime, which exports metrics and events when these variables are set:

```bash
export CLAUDE_CODE_ENABLE_TELEMETRY=1
export OTEL_METRICS_EXPORTER=otlp
export OTEL_LOGS_EXPORTER=otlp
export OTEL_EXPORTER_OTLP_PROTOCOL=grpc
export OTEL_EXPORTER_OTLP_ENDPOINT=http://your-collector:4317
```

Telemetry is optional for the port, and the agent runs identically whether it is on or off. Each tool call and API request emits an event tagged with a `prompt.id`, which links activity back to the originating prompt.